**Did my exporter drop a call?**

*First project with Claude Managed Agents. I have async tools on, and I believe the agent made a call that I can't find anywhere in my OpenTelemetry trace. Should I be debugging my collector?*

Check the session's events first. In Claude Managed Agents, a beta product, a session with async tools produces no OpenTelemetry span for a call that has no event. If the call you're looking for has no event, its absence from the trace is expected, and there was no span for your collector to lose.

Scripts are missing from the trace as well, since a script has no span either. For this reason, a tally of call spans isn't a reliable count of all the calls made in the session.